# Troubleshooting: tools and context behave differently after updating to Claude Code 2.1.268

These entries cover changes that shipped in Claude Code 2.1.268 on September 10, 2026.

## TodoWrite and the Task tools are gone

**Cause.** The release limited the task-tracking tools (TaskCreate, TaskGet, TaskUpdate, TaskList and TodoWrite) to certain models: Claude 3.x, Opus 4.0–4.7, Sonnet 4.0–4.6 and Haiku 4.5. Sessions on any other model were not offered them.

**Fix.** Set the environment variable before starting Claude Code:

```bash
export CLAUDE_CODE_ENABLE_TODO_TOOLS=1
claude
```

## A late-connecting tool loads deferred on Bedrock, Vertex or Foundry

**Cause.** This was intended. Version 2.1.268 made sessions on those three providers keep the tool list byte-stable for the length of a conversation. A tool that connected late was loaded deferred and did not rewrite the list. First-party sessions already worked this way.

## Environment details look relocated on Bedrock, Vertex or Foundry

**Cause.** The same release changed the system prompt on those providers to deliver environment, model and settings details as attachments, again to match first-party sessions. The details were still delivered.

## "Usage credits required for 1M context" persists after turning credits on

**Cause.** Usage credits switched on in the middle of a session took effect only after a restart, and 2.1.268 reworded the message to say so.

**Fix.** Exit Claude Code and start it again.